**Which Python modules get me a Google ID token with the right audience for Anthropic? I'd rather not hand-write the metadata request.**

Use `google.auth.transport.requests` and `google.oauth2.id_token`. For Workload Identity Federation to the Claude API from a Google Cloud workload, a short function builds a request object and fetches an identity token for the Anthropic audience:

```python
import google.auth.transport.requests
import google.oauth2.id_token

AUDIENCE = "https://api.anthropic.com"


def fetch_google_identity_token() -> str:
    request = google.auth.transport.requests.Request()
    return google.oauth2.id_token.fetch_id_token(request, AUDIENCE)
```

The audience should equal the `audience` value in your federation rule. In the Anthropic Python SDK, give this function to `WorkloadIdentityCredentials` as `identity_token_provider`, and the SDK handles the token exchange and refresh.